**Theme sound that vanishes mid-session**

When a theme's sound disappears from a Claude Desktop app session, another theme call may have dropped it. The speaker button usually leaves the title bar too; it stays only when the app displays it for a `$.audio.play` clip. Two fixes apply: disable any other Claude Code mod that sets a theme, and keep `sound` in the same call as every other theme setting in your own code, as in `$.theme.set({ ...look, sound })`, where `look` holds those settings. The calls responsible are `$.theme.clear()` and any later `$.theme.set` lacking `sound` (Code tab, v2.1.329 or later).